Building Complex Prompts (Industry Use Cases) is Chapter 9 of the Bedrock Edition of Anthropic's Prompt Engineering Interactive Tutorial. It opens with Complex Prompts from Scratch - Chatbot and continues with Complex Prompts for Legal Services. Two exercises come next, Complex Prompts for Financial Services and Complex Prompts for Coding, and the chapter closes with an item titled Congratulations & Next Steps.